**Archiving a session or stopping a run: one result for both**

Whether the agent halts a workflow run or the session gets archived, the Claude Managed Agents beta reports the same outcome, with nothing in the event to tell the two apart. Avoid a status message that asserts one cause, and leave room for causes beyond this pair. For the run, a background execution of a program the agent wrote to coordinate other agents, the `result` on `workflow_run.status_ended` is `{"type": "stopped"}`.